Enum values, the fixed set of choices that a JSON schema allows for a property, illustrate how structured outputs troubleshooting depends on the Claude model. On Claude 5.5 and earlier models, some problems have different causes, and enum values with different capitalization are one example. When diagnosing a mismatch, check whether the request used a model in that group or a later one such as `claude-opus-5-6`.